**`anthropic.advisor` in Claude Managed Agents events**

`anthropic.advisor` is the reserved name under which advisor consultations appear in the thread events of Claude Managed Agents (beta). A consultation emits the same thread events that other session threads emit on the primary thread, the session-level stream. On lifecycle events such as `session.thread_created`, the reserved name is the value of `agent_name`. On the event that delivers the advice, it is the value of `from_agent_name`.